**Q: I'm browsing the Zoom plugin in Anthropic's knowledge-work-plugins repo. Is there anything in it that collects the problems people keep running into with the Meeting SDK?**

Yes. The partner-built Zoom plugin in the anthropics/knowledge-work-plugins GitHub repository has a meeting-sdk skill, and one of that skill's reference files is titled "Forum-Derived Top Questions (Meeting SDK)". Its path is `partner-built/zoom-plugin/skills/meeting-sdk/references/forum-top-questions.md`. The file describes itself as a "high-signal checklist" of what developers repeatedly ask about the Zoom Meeting SDK, and it spans Web, Mobile, Desktop and Linux. Topics include signatures, Client View versus Component View, hiding meeting info, join failures, captions, waiting rooms, raw data and performance.